A city bus timetable checker handles an interrupted reply with a single follow-up request and then publishes whatever comes back. On the biggest networks, the published report is sometimes still unfinished.

The checker uses Claude's advisor tool (Messages API beta, header `advisor-tool-2026-03-01`), in which an executor model consults an advisor model. After `stop_reason: "pause_turn"`, the application appends the assistant message unchanged and resends with the same advisor tool and header. The API then runs the pending advisor call and continues the executor's turn in the new response. That response can end in `pause_turn` too, so the resume step belongs in a loop that repeats until another stop reason appears.

The step differs if the request enables Resumable Messages, which are in beta. The `pause_turn` response is then continued with its resumption token, and a continuation that enables the feature without a token can return a 400 error.